A hobbyist building a home weather assistant with Claude has been pasting her API key into the first cell of every notebook. She wants the key kept in one separate file and picked up automatically.

The Python setup in the Claude Cookbook recipe "Tool search with embeddings" works this way. The key goes in a `.env` file:

```
ANTHROPIC_API_KEY=your_key_here
```

The notebook then calls `load_dotenv()` from the `python-dotenv` package, which loads environment variables from the `.env` file, and creates the client with the `anthropic` Python SDK:

```python
import anthropic
from dotenv import load_dotenv

load_dotenv()
claude_client = anthropic.Anthropic()
```

She passes no key to `anthropic.Anthropic()`, because the client reads the API key from the environment. In the recipe, `load_dotenv()` runs before the client is created.